Last month Amara linked her GitHub account to Claude through the website. Now, following a teammate's notes, she types a setup command in her terminal and gets a warning she didn't expect. On her new laptop, the same command opens a browser page.

Both results are normal for `/web-setup`, the Claude Code CLI command that connects GitHub for cloud sessions using the GitHub CLI (`gh`) token. Because she had already connected GitHub in the browser, Claude Code warns that going ahead will replace that connection for her cloud sessions. If the browser connection suits her, she can leave it in place.

On the new laptop, `gh` is either missing or not authenticated, so Claude Code falls back to the browser onboarding flow. To use the terminal route there, she installs the GitHub CLI and runs `gh auth login` first.